Before indexing a century of scanned newspapers, a digital library needs a cost estimate for its board. The developer's spreadsheet still holds Claude Fable 5.1's rates of $10 input and $50 output per million tokens (MTok).

Claude Fable 5.2 (`claude-fable-5-2`), the successor to Claude Fable 5.1, is cheaper, so the sheet needs these figures per MTok:

| Item | Claude Fable 5.2 |
|---|---|
| Input / output | $8 / $40 |
| Batch input / output | $4 / $20 |
| Cache reads | $0.20 (0.025x) |
| 5-minute cache writes | $10 |
| 1-hour cache writes | $16 |

A run with 10 MTok of uncached input and 2 MTok of output comes to $160 at standard rates and $80 at batch rates. Cache-read prices differ by model, so each model in the spreadsheet needs its own row. Claude Fable 5.1, for example, charges $0.25/MTok.